**Q: My cleanup script expects an empty body when it deletes a Claude API telemetry destination. Is that right, or is there something I can check?**

There is a body to check. A successful call to the beta endpoint `DELETE /v1/organizations/telemetry_destinations/{destination_id}` returns a 200 response carrying a `BetaDeletedTelemetryDestination` object, which confirms that the destination was deleted. It has two fields. `type` is set to `"telemetry_destination_deleted"`, and `telemetry_destination_id` is a string with the ID of the deleted destination, in the form `tdst_...`.

```json
{
  "telemetry_destination_id": "telemetry_destination_id",
  "type": "telemetry_destination_deleted"
}
```

The ID value above is a placeholder. Your script can compare `telemetry_destination_id` with the ID it sent and verify the `type` value.